**`/init` in Claude Code**

The `/init` command in Claude Code scans a project and writes a file called `CLAUDE.md` containing its build commands, architecture and conventions. Every future session loads that file automatically, so Claude starts with context. Run it once, early, in any repo that you will work in more than once:

```
/init
```